A $25.00 ceiling on a Claude Managed Agents (beta) session is expressed as the string `"2500"`, because the unit is cents. The ceiling also covers any workflow runs that the agent starts, so their cost is not outside the limit. With the Python SDK, the value goes in `amount` under `max_list_cost`, inside the `budget` argument given at session creation.

```python
session = client.beta.sessions.create(
    agent=agent.id, environment_id=env.id, async_tools={"type": "enabled"},
    budget={"type": "limit", "max_list_cost": {"amount": "2500", "currency": "USD"}},
)
```